The most expensive step in the modern agent development loop is evaluating the output, according to Jack Hayford of the AI cybersecurity company Outtake. His team had direct experience of that expense. Early on, its engineers performed a manual review after each run of their Claude-based investigator, and working through a 30-minute transcript of all the agent's actions was brutal and didn't scale. The agent under review was the Recon Agent, which investigates the network behind an impersonation.